**Naming and output paths in the Claude Code Migration Kit**

The Claude Code Migration Kit (GitHub repository anthropics/code-migration-kit-with-claude-code) is Anthropic's starter kit for running large-scale language migrations with Claude Code. It includes a translation rulebook template, `templates/RULEBOOK.md`, that every implementer, reviewer and fixer reads before touching code. Section 4 of that template covers naming and output paths, and it opens by explaining why they matter. Done-ness is detected by output files existing on disk, so the naming and path rules are what make the whole run resumable. The template says of them, "They are not style preferences."

The first rule is a mapping that the user fills in, from a source path pattern to a target path pattern. The principle behind it is "One source file, one target file," and an exception is allowed only when a rule in the rulebook provides for it. Two further placeholders follow, one for a module or package naming rule and one for a test file naming rule.

The remaining two items concern how translated files refer to each other. The import specifier convention for the target's module system is to be decided once, because otherwise every implementer rediscovers it. The template's example is TypeScript nodenext, which requires `./mod.js` specifiers for `.ts` files.

Shared code needs an assigned owner as well. Each shared type and helper that the translations import must be given a home module. The template's examples are the canonical owner of the value union, type-dispatch helpers and repr emulation. Its warning is that a shared type left unassigned "becomes N incompatible local copies."